Imagine a client-side tool returns a download link with what seems to be an API key embedded in it. Claude cannot retrieve that link unless the same key also shows up in the system prompt or in a user message's text. Passwords and other apparent credentials in a URL are treated the same way. The restriction belongs to the web fetch tool on Claude Platform and helps limit data exfiltration, though some risk is left.